**A scout who keeps researching a player already sold**

A football club's analytics desk has several agents profiling transfer targets at once, each in its own thread of a multiagent session on Claude Managed Agents. News breaks that one target has signed elsewhere. The analyst wants that profile dropped while the other profiles carry on, and the current workaround is to halt the entire session and start over.

A targeted interrupt does the job. The app sends a `user.interrupt` event to `POST /v1/sessions/{id}/events` and passes the `session_thread_id` of the thread working on that player. That one thread is stopped.

The ID is essential, because an interrupt without `session_thread_id` reaches every non-archived thread, including the primary one. An interrupted agent does not see the interrupt as a message and simply halts. If all threads are paused at the session's budget cap, the interrupt is accepted but ignored.